Some organizations have to check schemas themselves after moving to Claude Fable 5.2 or Claude Mythos 5.2. Their requests carry no `strict: true` on tools and no `output_config.format`, they prompt for a tool by name under `tool_choice` `auto`, and application code validates tool input and output. The reason is that both forms of structured outputs, JSON outputs and strict tool use, are unavailable for these two models in an organization that uses customer-managed encryption keys.